`run_tools_eagerly` (Python), or `runToolsEagerly` (TypeScript), is an option of the Claude SDK tool runner, the beta helper that automates the tool loop. When it is on, a complete tool call can run before the turn stops. The call may therefore have run already if the turn ends with `schema_enforcement_failed`, the stop reason for a schema mismatch on models later than Claude 5.5. Leave the option off for tools with side effects.